**`parentSettingsBehavior: merge` and the plugin MCP keys (Claude Desktop on 3P)**

`parentSettingsBehavior: merge` matters to three managed-configuration keys of Claude Desktop on 3P (third-party deployments): `allowedPluginMcpServers`, the allow list of remote MCP servers for plugins; `deniedPluginMcpServers`, the matching block list; and `strictPluginOnlyCustomization`, which stops MCP servers that users and repositories add to Claude Code. Without `parentSettingsBehavior: merge`, Claude Code managed settings usually win over each of these keys.